A guitar teacher who sells video lessons through ClickFunnels is ready to link his account to Claude. He assumes he will have to dig up an API key or paste his login details into the chat, and he would rather do neither.

The ClickFunnels connector for Claude connects via OAuth, an authorization method, and its listing in the Claude marketplace states that "no passwords or API keys are shared with Claude." The teacher therefore has no key to copy into a conversation and no password to hand over. He needs a ClickFunnels account with team admin access, and while connecting he chooses which workspaces Claude can access and which read/write permissions it gets in each category.